**Still getting `Failed to fetch` with `--no-install-recommends` on the offline Claude Desktop `.deb`. Now what?**

Read which package the message names, and install that package first. This is the fallback command for the offline Linux package of Claude Desktop on third-party (3P) when `apt` can't reach a mirror:

```bash
sudo apt install --no-install-recommends ./claude-desktop-offline.deb
```

It skips the packages for tasks, the sandbox and SSH remote sessions, plus `gnome-keyring`. If `apt` stops with `Failed to fetch` even then, Claude Desktop needs the package named in the message, because the offline `.deb` doesn't include the system packages that the app uses. The skipped packages also need to be installed before people start work, though `gnome-keyring` isn't needed on a device with KDE Plasma.